**From `400 scan_failed` to a successful promotion**

A request to serve a plugin version returns `400 scan_failed` one day and succeeds on a later day. One explanation in a Claude Enterprise organization is that a person overrode the failed content scan in claude.ai. Two kinds of people can do that: organization owners, and members with a custom role that can manage **Libraries**. The Plugins API may then show the scan as `completed` with `warn`, still carrying the failure's `reason`. Serving and promotion stay open only while that reading lasts. The claude.ai action behind the change is called allowing the version.